A restaurant-reservation agent passes its Claude requests through a logging layer that sorts JSON keys alphabetically for tidier diffs. First requests bypass that layer, while follow-ups go through it, and the follow-ups fail with `resumption_request_changed` although no value differs.

The agent uses Resumable Messages (beta, header `resumption-2026-10-08`), in which a resuming request continues a stopped turn with a resumption token. That request must keep the JSON keys in `tools` and `output_config` in the same order as before. These two schema fragments hold the same data in a different order:

```json
{"party_size": {"type": "integer"}, "date": {"type": "string"}}
```

```json
{"date": {"type": "string"}, "party_size": {"type": "integer"}}
```

Some JSON libraries and databases reorder keys in this way, and the request can then return the error. The repair is to serialize `tools` and `output_config` identically for every request of the turn.